**What a message thread keeps, and what each request must still carry**

A message thread, a beta feature of the Claude API's Messages API, holds a conversation on the server for a short time so that later requests upload only the new turn. The first request of a thread is the create request, and every later one is a continue request. The server keeps some parts of the create request and expects the client to keep supplying others.

The thread retains the system prompt and the tool definitions. `system` and `tools` are therefore create-only: they go on the create request, along with any `cache_control` breakpoints placed on them, and nowhere else. A continue request that includes either field gets a 400 error, and setting the field to `null` counts as including it.

A second set of fields is checked on every request. These fixed fields are `model`, `tool_choice`, `thinking`, `mcp_servers`, `context_management`, `output_config`, the `skills` in `container`, the top-level `cache_control`, and the set of betas in the `anthropic-beta` header. Each request repeats them with the values from the create request. When a value differs, the API answers with a 400 error whose code is `thread_fingerprint_mismatch`, and the message names the fields at fault.

Three things are never stored: MCP server URLs, MCP authorization tokens, and the container `id`. Any request that uses MCP servers or a container has to send `mcp_servers` or `container` itself. Each server's authorization token is exempt from the fixed-value rule, so a refreshed token can replace an old one between requests.

The SDK thread helper, created in Python with `client.beta.messages.thread(...)`, applies the first two rules automatically. It drops `system` and `tools` from continue requests and resends the fixed fields on every turn.